On a shared build machine at a drone-photography studio, someone exported `ANTHROPIC_AUTH_TOKEN` long ago. Wei sets `ANTHROPIC_PROFILE` to the studio's deploy profile, runs Terraform, and still ends up with the old credential.

The Anthropic Terraform provider uses the first credential that it finds, in this order:

1. `profile`, `api_key` or `auth_token` in the provider block
2. `ANTHROPIC_API_KEY`
3. `ANTHROPIC_AUTH_TOKEN`
4. the profile named by `ANTHROPIC_PROFILE`
5. the federation environment variables
6. the active profile

The leftover token ranks third and Wei's variable fourth, so the token wins. Unsetting it works on this machine. Naming the profile in the provider block works regardless of the environment, because the block comes before every variable:

```hcl
provider "anthropic" {
  organization_id = "00000000-0000-0000-0000-000000000000"
  profile         = "deploy"
}
```